The honest-limits file in Anthropic's binder-gauntlet skill, which designs and checks de novo miniprotein binders, divides immunogenicity risk into parts. Its dossier sentence reads: "Immunogenicity risk has a computable component (predicted T-cell epitope content, aggregation) and non-computable ones (impurities, route, target biology, pre-existing antibodies); the decisive assessments are in vitro and clinical." Claude is told to use this developability caveat verbatim or close to it.